**Q: As far as I know, marking a folder `ro` in `allowedWorkspaceFolders` does nothing once someone works over SSH in Claude Desktop. Still true?**

That changed with Claude Desktop v2.31226.0 (2026-10-08). From that release, Claude's file tools in SSH sessions could no longer modify a folder marked `ro` (read-only) in the managed key `allowedWorkspaceFolders`, which matched the behavior of a local Code session.

Two kinds of host are exceptions. The restriction is not enforced on Windows hosts. It is also not enforced on a host that has Claude Code managed settings of its own, unless those settings set `parentSettingsBehavior` to `merge`. Check your SSH hosts for both cases before you count on the `ro` mark.